**Can I make my plugin inventory incremental by timestamp?**

*Walking the whole list each night seems wasteful when the Claude Enterprise Plugins API gives me `updated_at`.*

Read the full list every run. `updated_at` normally reveals new content or a new served version, but it has three blind spots:

- **Scan-only changes.** When just `content_scan` changes, for instance when a verdict arrives late, the timestamp stays put.
- **Waiting versions.** A version that is stored but not yet served moves `updated_at` when it becomes served, and not necessarily when it is stored. Compare `latest_version_id` with last run's value to spot it.
- **Removals.** A Git synchronization or an account deletion removes a plugin with no event. Its absence from the complete list is what tells you.

Page through `GET /v1/organizations/plugins?limit=100` until `next_page` is `null`.